**We'd like to review a plugin build before it's promoted. The plugin list says `contained` and `pass`. Is that the new build's result?**

Not if the build is unserved. In the Claude Enterprise Plugins API, a plugin's `reach` and `content_scan` describe the served version, the one members currently receive. Compare `latest_version_id` with `served_version_id`. When they differ, a newer version exists that is not served, so list the versions with `GET /v1/organizations/plugins/{plugin_id}/versions` and run your flagging tests on it.

If the unserved version meets one of those tests, download its files for review. Use this endpoint, with that version's ID in place of `{served_version_id}`:

```
GET /v1/organizations/plugins/{plugin_id}/versions/{served_version_id}/content
```